Too little information about a tool is the usual reason Claude calls it incorrectly through the Claude API, such as by leaving out parameters the tool requires. During development, the best approach is therefore to supply that information and retry the request. The place to add it is the tool definitions, by writing more-detailed text in their `description` values.